**Fast MCP event delivery when nobody can keep a connection open**

Some deployments want events promptly but cannot leave a stream running between client and server. They have an option when the server can send HTTP requests outward and a reachable endpoint exists on the receiving side, run either by the client itself or by a proxy on its behalf. The Model Context Protocol (MCP) Events extension, specified in SEP-3415 of 2026-10-05, names this option webhook delivery. A client sets it up through the `events/subscribe` method.